**Q: I'm new to Zoom's API. Before my web app can join a meeting, the server has to look it up somehow. What does that call look like, and what should I keep from the response?**

In the backend example for Pattern 3 (REST API + Meeting SDK events) from the Zoom plugin in anthropics/knowledge-work-plugins, the server sends `GET https://api.zoom.us/v2/meetings/${meetingId}` with an access token in an `Authorization: Bearer` header. The code keeps four fields from the response: `id`, `password`, `topic` and `join_url`.

```javascript
async function getMeetingDetails(meetingId) {
  const token = await getAccessToken();

  const response = await axios.get(
    `https://api.zoom.us/v2/meetings/${meetingId}`,
    { headers: { 'Authorization': `Bearer ${token}` } }
  );

  return {
    id: response.data.id,
    password: response.data.password,
    topic: response.data.topic,
    join_url: response.data.join_url
  };
}
```

Here `getAccessToken()` is a helper that returns an OAuth access token.